An organization may want every Claude Platform feature while still signing in through AWS, being billed by AWS, and drawing down its existing AWS commitments. Anthropic summarized that combination as getting "the full set of Claude Platform features with AWS authentication, billing, and commitment retirement." The offering that provides it is Claude Platform on AWS.